Aaliyah, a grants officer, attaches a spreadsheet and a slide deck to a conversation on her Windows PC and asks Claude for a summary. Claude can't read either file, and no preview shows up. Her agency's IT team recently limited her account while her PC awaits an upgrade.

The cause is the missing virtual machine. In Claude Desktop for Claude for Government, Office files attached in Chat depend on the virtual machine that the app manages on the device. Her **Claude Desktop home** setting is **Chat only**, so on a current app version it is neither downloaded nor started. Without it, Claude can't read Word, Excel, or PowerPoint attachments, and Chat can't preview them.

For now Aaliyah opens those files in their own apps. IT should reset **Claude Desktop home** when her PC meets the virtualization requirements.